**Our reviewer wants to diff my handwritten EFS role JSON against the template line by line. Seems redundant when the Console has a test button. Who's right?**

Your reviewer is. The **Test setup** button for Enterprise Frontier Safeguards (EFS, in beta) customer-owned storage on Amazon S3 has Anthropic check your bucket, its key and the roles for Sealed Safety Data, but it doesn't read any role's permissions or trust policy. A pass therefore can't tell you that those policies match the CloudFormation template.

When you create the IAM roles with your own tooling, that comparison is yours to make. Go through every role and check both its permissions and its trust policy against the template.